A site owner who wants the strongest assurance that some material stays out of Claude's web search outputs should take that material off the site. Anthropic names several controls for keeping a website's content from surfacing when Claude searches the web, and it identifies deletion from the site itself as the best of them. No content type is excluded, so the approach is not limited to images and video the way robots.txt crawl rules are.